# Design note: why tool shape matters in a Claude API agent

Responsibility in a Claude API agent is split between two parties. Claude emits tool calls, and the harness, meaning the developer's code around the model, handles them. Claude doesn't know the application's security boundary, its approval policy, or its UX surface. What the harness can do about those concerns is determined by the shape of the tool calls that it receives.

Consider a bash tool first. Its strength is broad programmatic leverage: with shell commands, Claude can perform almost any action. The cost falls on the harness, which sees only an opaque command string. Listing a directory and deleting data arrive in the same form, so the shape of the call tells the harness nothing about which action is intended.

A dedicated tool changes what arrives. When an action is promoted out of bash, the harness gains a hook specific to that action, with typed arguments. It can intercept the call, gate it, render it in the interface, or audit it.

File editing shows the difference concretely. Suppose that Claude reads a file and a developer then saves a change to it before Claude writes. A dedicated `edit` tool can detect that the file changed after Claude's last read and reject the write. The invariant that writes must rest on a current read is one that bash can't enforce.